**Claude Code's /bug won't submit**

*I ran `/bug` and tried to send it blank, like I've done before. It won't go through. Why?*

An empty report is no longer accepted. Claude Code 2.1.178 (June 15, 2026) changed `/bug` so that it requires a description before submitting. Write what went wrong and then send it.

That release made a second change to the command: it stopped using model-refusal text as the title of the GitHub issue. If you remember seeing reports whose titles read like a refusal from the model, that was the earlier behavior. Both changes apply from version 2.1.178 onward, which you can check with `claude --version`.